**Q: Claude Pro, monthly to yearly. Where do I click?**

The switch from monthly to annual billing on a Claude Pro plan takes five steps:

1. Go to Settings > Billing.
2. Find your Pro subscription details and click "Adjust plan" next to them.
3. On the upgrade page, select "Get Pro annual plan."
4. Review the annual price shown on the next screen.
5. Click "Confirm subscription."

Once you finish the last step, your billing period changes from monthly to annual immediately, and your next billing date is set to one year from the day you switched.